An appliance repair app needs Claude to read product manuals. Some PDFs are uploaded by technicians, while others sit on manufacturers' websites. So far the Java developer has been stripping the text out with a separate library and pasting it into the prompt.

PDF and document input on the Claude API takes the file itself. In the Claude Java SDK, a document block is built with `DocumentBlockParam.builder()`, and `.source(...)` says where the PDF comes from. `Base64PdfSource` carries base64-encoded data, which suits the uploads. `UrlPdfSource` carries a URL, which suits the hosted manuals. A `.title(...)` is optional.

```java
DocumentBlockParam uploaded = DocumentBlockParam.builder()
    .source(Base64PdfSource.builder().data(base64String).build())
    .title("My Document")        // optional
    .build();

DocumentBlockParam hosted = DocumentBlockParam.builder()
    .source(UrlPdfSource.builder().url("https://...").build())
    .build();
```

Either block is wrapped in `ContentBlockParam.ofDocument(...)` before it joins a user message.